**Pruning old versions of a skill**

*Newbie question! I want a script that publishes a new version of one of our Skills on Claude Platform on AWS and then drops the oldest version. I guessed `CreateSkill` plus `DeleteSkill`. Did I guess right?*

Neither one applies here. Both of your script's writes act on versions, and version writes fall under a single AWS IAM action, `UpdateSkill`:

```text
POST   /v1/skills/{id}/versions            UpdateSkill
DELETE /v1/skills/{id}/versions/{version}  UpdateSkill
POST   /v1/skills                          CreateSkill
DELETE /v1/skills/{id}                     DeleteSkill
```

`CreateSkill` adds a new skill and `DeleteSkill` removes a whole skill. Grant `aws-external-anthropic:UpdateSkill` instead, plus `GetSkill` if the script reads `GET /v1/skills/{id}/versions`. Note that any principal with `UpdateSkill` can remove individual versions even without `DeleteSkill`.